Section 6.1.2 of the FDA Clinical Protocol Template in the anthropics/healthcare clinical-trial-protocol skill acknowledges that much of its dosing guidance is specific to drugs, but notes that similar considerations apply to certain devices. Some devices have adjustable settings, including those related to energy delivery to participants, and others must be sized correctly for individual participants. The template says such considerations should be described for devices, as applicable.